**From a broken conversation to a line of code**

To trace lost reasoning on a preserved-thinking model such as Claude Sonnet 5.5 back to its cause, a developer compares each request body with the next one and reads the harness code. That work narrows the search before paying for replays. The Claude API's diagnosis then describes what kind of history edit invalidated the thinking blocks, and the earlier comparison and reading pin it to a specific line. Ranked by strength of evidence, the three sources run: API diagnosis first, request-body diff second, code third.